A developer building a log-triage agent for a hosting company writes in Go. She wants a notification to trigger "fetch a job and run it" on her own servers, and searches the SDK for a single function that does so.

The Go SDK for Claude Managed Agents has no `RunOne` convenience for self-hosted sandboxes, the environments where your worker executes the agent's tools. After a `session.status_run_started` webhook, create a poller that claims items from Anthropic's work queue:

```go
poller := environments.NewWorkPoller(ctx, client, environments.WorkPollerOptions{
	EnvironmentID:      environmentID,
	EnvironmentKey:     environmentKey,
	BlockMs:            param.Null[int64](),
	ReclaimOlderThanMs: param.NewOpt[int64](2000),
	Drain:              true,
	AutoStop:           param.NewOpt(false),
})
```

A null `BlockMs` makes polling non-blocking, `Drain` stops on an empty queue, and `ReclaimOlderThanMs` re-claims items leased to a dead worker. `AutoStop` is false since `worker.HandleItem`, which receives each claimed item, force-stops it. Run this in a goroutine off `context.Background()`.